Before a Rust file can call `client.beta().environments().create(params)` for Claude Managed Agents (beta), the types that make up `params` have to be in scope: one for the request, one for the cloud configuration and one for limited networking. The `anthropic` crate keeps types in the module of their resource, so a single import from the `environments` module covers them.

```rust
use anthropic::types::beta::environments::{BetaCloudConfigParams, BetaLimitedNetworkParams, EnvironmentCreateParams};

let params = EnvironmentCreateParams::new("my-dev-env")
    .config(BetaCloudConfigParams::new().networking(BetaLimitedNetworkParams::new()));
```